**I'm brand new to the Kahoot! plugin for Claude and don't know what to type. Are there any suggested starter requests?**

The Kahoot! plugin's listing in the Claude marketplace offers five, which it calls onboarding prompts:

- "Turn my study notes into a kahoot I can practice with"
- "Make a 10-question game from this article"
- "Create a quick knowledge check for my team"
- "Build an onboarding kahoot for new employees"
- "Create an icebreaker game for a team meeting"

The first two start from material you already have, namely notes or an article. The other three describe a workplace activity for a team or for new employees.